Beekeepers open a hive-advice app, load their own apiary records, and ask several questions in one sitting. The developer put those records at the top of the prompt "for context," ahead of the general beekeeping handbook that every user receives. As a result, no two users share any processed text.

Prompt caching in the Claude API matches from the start of the prompt, so the order should be swapped. Content that never changes, like the handbook, belongs early, before any breakpoint (a block marked with `"cache_control": {"type": "ephemeral"}`). This is the global prefix. Content that changes per session, like one keeper's records, follows it and is cached per session.

Breakpoints go at the boundaries between stability classes: one closing the handbook and one closing the records. A different keeper's records then invalidate only what comes after the handbook, while repeated questions in one session match both parts.